**`denyRead`, `allowRead`, and read `ask` entries on Linux and WSL2**

In Claude Code's `sandbox.filesystem` setting, `denyRead`, `allowRead`, and `ask` entries for reads follow two wildcard rules on Linux and WSL2. A trailing `/**` works, so `~/build/**` and `~/build` cover the same directory. Every other wildcard works only after the first directory name of the entry's full path. For a home directory of `/home/alice`, the entry `~/keys/*.pem` meets that rule:

```text
~/keys/*.pem              the entry
/home/alice/keys/*.pem    its full path
```

The first directory name is `home`, and the `*` comes later in the path.